**When a scheduled task pauses or never starts**

Deleting a cloud session can pause the scheduled tasks running inside it, and a scheduled run can be unable to start if its settings demand a sandbox that its location lacks. Both situations became visible on November 12, 2026, with Claude Code 2.1.323. In Claude Code on the web, the session's Delete dialog gained a warning for the first case, and a failure notification was introduced for the second.